A business unit analyst asked Claude Cowork to explain the month's movements and got comments on small lines his executives don't care about. Two additions to the prompt address that.

The first is a materiality threshold, the line that separates movements worth explaining from the rest. Writing "for every line that moved more than 10% or $50K" makes the narrative cover what matters and skip everything else.

The second is the audience. A phrase such as "in plain English for a leadership audience" tells Claude who is reading. The same numbers are then written with less line-level detail and more interpretation than an audit version would carry. With both in the prompt, Cowork knows which lines to discuss and how to pitch the discussion.